A learner with 2.5 hours can go from first launch of Cowork to confident daily use. Four lessons titled together "Meet Claude Cowork" open the path, four more form "Make Claude Cowork yours," two make up "Use Claude wherever you work," and the last four are "Sharing and safety in Claude Cowork." These four parts, plus 1 quiz, are the Claude Academy course "Introduction to Claude Cowork."